# Decision guide: forking or adapting Claude for Financial Advisors

This guide is for a developer who plans to change the agents in the GitHub repository anthropics/claude-for-financial-advisors, home of Anthropic's plugin for financial advisors.

**If you need the license terms:** the repository uses the Apache License, Version 2.0, with copyright 2026 Anthropic PBC.

**If you are about to start a fork:** read CONTRIBUTING.md first. It describes how the plugin is put together and which design rules to keep when forking or adapting it.

**If you hope to send changes back:** bear in mind that the repository is not actively monitored. CONTRIBUTING.md sets out the CLA (contributor license agreement) requirement in case a pull request is ever reviewed.

**If you want to give an agent more tools:** review what that agent ingests before widening its tool list, as the README advises. The skills and agents are instructions rather than code, and only some guardrails are structural. Those are the read-only allowlist on the file-parsing subagents (helper agents that parse files) and the denial of shell, file-write and web tools to the subagents that read connectors. The README asks adapters to keep the read-only and shell rules in place.

**If you are choosing among connectors,** the links to third-party systems: prefer those that expose read-only tools.

**If your change touches tables or spreadsheets:** note how the agents' untrusted-content rule treats values from third-party material. Such a value is escaped in a table cell, and a spreadsheet conversion keeps it as text, never as a formula.

**If you find a security vulnerability:** report it as SECURITY.md describes.